**Q: Fable and Mythos on Microsoft Foundry: hosting and access?**

Both families are Hosted on Anthropic only, with no Hosted on Azure version. That covers three Claude Fable models (`claude-fable-5-2`, `claude-fable-5-1`, `claude-fable-5`) and three Claude Mythos models (`claude-mythos-5-2`, `claude-mythos-5-1`, `claude-mythos-5`).

Access is where they differ. Claude Mythos 5.2, 5.1, and 5 are each marked limited availability, a label the Fable models don't carry. For Claude Mythos models, authenticate with Microsoft Entra ID tokens. Claude Mythos Preview is a research preview, and on Foundry it is available to invited customers, so you need an invitation to use it.